A prefix check failure on Claude Fable 5.2 comes back as a 400 error. One way to trigger it is to resume a stored conversation after the `system` field, the `tools` field, or an earlier message has been changed, since such a request can fail the check. For that reason, roll out revised system prompts, edited tool descriptions, and updated agent notes or rules in new conversations only, and leave stored conversations with the content they already had.